Some Claude API tools need no execution code in the application, because Anthropic runs them. Turning one on in the request is the developer's part, and there is no `tool_result` block (the block that reports a client-run tool's output) to build for it. Four tools work this way: `web_search`, `web_fetch`, `code_execution` and `tool_search`. Together they are known as server-executed tools.